A developer who wants Claude's help through a whole piece of software work, from the initial plan through writing, debugging and finally shipping, has a dedicated Anthropic product for that purpose. It is designed to fit wherever that developer already writes code. The name of this product for building software with Claude is Claude Code.